**Which EFS bucket contents can a platform lock by disabling a key?**

An Enterprise Frontier Safeguards (EFS, beta) bucket on Google Cloud can hold encrypted records, Safety Cases, and readable text copies of flagged prompts and responses. Only access to the first kind can be cut off by turning a key off. The other two use the encryption of the bucket itself. Cutting off the records has a price, as end customers' requests to Claude stop when the key is disabled. This control exists only for platforms that chose to create their own encryption key, which is optional.